A tester on a travel-booking chatbot removes a trial customer's record, then sends another chat message under the same identifier. Claude still answers. She files a bug saying the removal failed.

This behavior is expected on Claude Platform. The record is a user profile, whose `uprof_` ID accompanies an end customer's inference requests. After `DELETE /v1/user_profiles/{id}` succeeds, the user profile endpoints return a `404` for that ID. Inference requests catch up more slowly: those carrying the deleted ID can still succeed for up to about 10 minutes. Once that window passes, the platforms that check the ID on every request reject them with a `400`.

To verify the delete, the tester can call `GET /v1/user_profiles/{id}` and look for the `404`. The chatbot itself should stop sending the deleted ID on every platform, whether or not requests with it still succeed.